**Decoding a Stripe error with Claude**

When a Stripe integration returns an error, a developer wants to know what it means, what commonly causes it and which code remedies it. With the Stripe plugin for Claude installed, one command supplies the plain English explanation, the common causes and the remediation code. It accepts either the error's code or its message, placed after the command name, which is:

```
/explain-error
```